Tool input that shows up in big chunks, or in a single delivery when the call ends, can surprise a developer who enabled fine-grained tool streaming on the Claude API with `eager_input_streaming` and expected fragments from the start of each parameter. Turning the feature on does not rule out that pattern for every kind of tool. It is a known behavior of the input of a strict tool.